Bolta for Social Media is a plugin listed in the Claude marketplace on claude.com. According to its listing, it plans, writes and schedules social media posts in the user's own voice, keeps posting going every week through Bolta routines, and runs campaigns for launches. The default behavior is approval first: the listing states, "By default nothing goes out until you say yes."